**Test plan: an upload form that forwards files to the Claude API**

The form accepts a file, places it in a `document` content block and calls the Messages API on the first-party Claude API. Each case below names an input and the behavior that the form should show.

1. **A password-protected or encrypted PDF.** The form rejects it, because Claude's PDF support requires a standard PDF without either.
2. **A 120 MB payload plus 15 MB of other content.** The form blocks the request. The 128 MB ceiling covers the entire payload, and the figure differs on other platforms.
3. **A 140-page PDF.** It passes the page check against the 600-page maximum. It fails the check when the request's context window is under 1M tokens, where the maximum is 100 pages.
4. **A 90-page PDF of tiny print and complex tables.** The page check passes, but the call may still fail, since dense PDFs can fill the context window first. Large PDFs can fail early even through the Files API. The form should suggest splitting the document into sections or, for a large file, downsampling its embedded images.
5. **`notes.md`, `log.txt` or `orders.csv`.** No conversion is needed. The form uploads the file to the Files API with MIME type `text/plain` and references the resulting `file_id`.
6. **`budget.xlsx` or `letter.docx`.** Document blocks do not support these binary formats, so the form converts them to text or PDF before sending.
7. **A link to a PDF, after an organization admin has turned off PDFs by URL in the Claude Console.** The request fails with `organization_media_urls_disabled`. The form should resend the PDF as base64 data or by `file_id`.